A tabletop role-playing campaign bot runs for weeks in a single thread, and its developer has been deleting the oldest turns by hand, which erases plot threads that players still care about. Threshold compaction in the Claude Messages API replaces that chore: once input reaches a token threshold, the API writes a summary and continues from it. The feature is in beta. Send the `compact-2026-01-12` beta header and put one entry in `context_management.edits`.

That entry has four parameters:

| Parameter | Type | Default | Purpose |
| --- | --- | --- | --- |
| `type` | string | required | Must be `"compact_20260112"` |
| `trigger` | object | `{"type": "input_tokens", "value": 150000}` | When to compact |
| `pause_after_compaction` | boolean | `false` | Pause once the summary is generated |
| `instructions` | string | `null` | Custom summarization prompt that fully replaces the default |

Only `type` is mandatory, so the campaign bot can begin with `{"type": "compact_20260112"}` and add the other three later.